**Withdrawing approval from a GitHub account without breaking its link to Claude**

To drop a GitHub account from a Claude organization's allowed list while the link stays in place, an Owner on a Team or Enterprise plan selects it under **Allowed** on the Git providers page and clicks **Disallow**. Unlinking goes further, because an allowed account that is unlinked loses its place on the list as well. For reviewing unapproved accounts, organizations are found by expanding **Not allowed** and personal accounts by expanding **Linked personal accounts**, with **Unlink** and **Allow** as the two choices.